Since the language-specific MCP SDKs already abstract away many concerns, a developer new to the Model Context Protocol (MCP) can concentrate on one question: how does a server supply context to an AI application? The part of the architecture that answers it, and that most developers will likely get the most use from, is the data layer protocol. For specific implementation details, the place to look is the documentation of the SDK for the chosen language.